After answering questions about his classes and study habits, a 2L wants to see exactly what was recorded about him and where it went. With the law-student plugin from Anthropic's claude-for-legal repository, the cold-start-interview skill writes his answers into a practice profile, the configuration that the plugin's other skills draw on. The profile follows the template at `${CLAUDE_PLUGIN_ROOT}/CLAUDE.md`, and the skill keeps it short because it is about one person. The finished configuration is stored here:

```
~/.claude/plugins/config/claude-for-legal/law-student/CLAUDE.md
```

It is a plain text file, so he can open it, read what was captured and edit it directly. The template path and the config path are different places: the first supplies the structure, and the second holds his completed profile.